**I'm juggling several cases. How does /privilege-log-review know which one I mean, and can files from one leak into another?**

The litigation-legal plugin in Anthropic's claude-for-legal repository turns matter workspaces on by default, so each case has a workspace of its own. With workspaces enabled and no matter active, the privilege-log-review skill asks which matter you mean and invites you either to say `practice-level` or to run:

```
/litigation-legal:matter-workspace switch <slug>
```

It then loads the active matter's `matter.md` for context and overrides, and writes outputs to:

```
~/.claude/plugins/config/claude-for-legal/litigation-legal/matters/<matter-slug>/
```

On leakage, the skill's instruction is never to read another matter's files unless `Cross-matter context` is `on`.